**Q: I've hooked up about a dozen services to Claude. Is there any way to control how it pulls them all into a chat?**

Yes. The setting you want is called **Tool access**. It controls when and how your connectors (the services you've connected to Claude) are loaded into a conversation. Managing that loading helps Claude work more accurately and efficiently, and it matters most once you've added 10 or more connectors, so a dozen puts you right in the group it was designed for. Tool access offers three modes, Auto, Always available, and On demand, and you choose one per conversation from the chat itself.